**Decision guide: configuring a file policy for the browser toolset**

The browser toolset in Anthropic's Python and TypeScript SDKs (beta) accepts a file policy, an object that confines the files Claude's browser session uploads and downloads. Python ships `BetaLocalFilePolicy` and TypeScript ships `BetaNodeFilePolicy`. Four questions settle the setup.

**Does the task upload anything?** If it doesn't, keep the defaults. `file_upload` is off until enabled, and lacking a `file_policy` (`filePolicy` in TypeScript), any upload that supplies a path or document ID is refused. If it does, enable the member, supply the required `confirm` callable, and pass a file policy.

**Does the browser share a filesystem with the SDK process?** The shipped policy examines paths where the SDK runs. It is the right choice only when the browser uses that same filesystem. Remote and hosted browsers fall outside its protection and call for another approach.

**Which directories?** Pick a single upload directory holding nothing except the task's files. Every upload path is resolved, symlinks included, and one that lands beyond the upload roots is rejected. Pick a separate download directory. Making it an upload root, a child of one, or a parent of one triggers a configuration error. Symlinks are treated less thoroughly here than in upload paths: the overlap check can miss one, so you must make sure no link equates or nests the directories.

**Should state reports carry download paths?** Two conditions must both hold before the SDK includes `path`: `expose_download_paths` (`exposeDownloadPaths` in TypeScript) is true, and the file is within the download directory. Setting the flag to false leaves paths out.